A genealogy startup has an agent on Claude Managed Agents that browses online archives and drafts family trees. The developer hesitates to restrict the organization to office and server addresses, fearing that the agent will lose access to those archive sites.

IP allowlisting (beta) won't have that effect. In a Claude Platform organization, it doesn't apply to the agents themselves or to any networking in the Claude Managed Agents runtime. It neither blocks nor restricts what the agent connects to while it runs.

What it checks are requests to five Claude Managed Agents endpoints: Agents, Sessions, Environments, Vaults, and Memory stores, made with an API key or a Workload Identity Federation token. The startup's backend calls the Sessions endpoint, so the backend's public IP address belongs on the list. Requests to those endpoints from an unlisted address are rejected.